Three separate relational data streams on a LabKey Server, team email, and code with release tags on GitHub all feed a Python MCP server, a data-access integration that Claude wrote for the MacCoss Lab. Its purpose is to let Brendan MacLean see test failures, exceptions and open support threads from the Skyline software's nightly test infrastructure before his workday starts. The result is the daily summary email that Claude Code produces every morning.